Lena, who watches the tooling budget at a small agency, is about to let an agent fix failing checks and answer review comments in a busy client repository. She wants a cautious first week and assumes some default cap will keep the bill small.

The agent is PR Steward, the Claude Ship agent that pushes commits with fixes to GitHub pull requests, in public beta on Team and Enterprise plans. Two setup details matter to her. First, the repository should initially be set to **Manual (@claude steward)**. Second, PR Steward has no spend limit of its own until someone sets one, so Lena should set one rather than count on a default.

PR Steward is billed on token usage through the organization's usage credits, separately from the plan's included usage. It is set up after Code Review, starting with one repository.